Release engineer Jonas is reviewing how Canopy's frontend should be compiled before its files are served to users, and he wonders whether debugging maps must ship too.

The Canopy build plan (`prompts/canopy/BUILD_PLAN.md` in the archived repository anthropics/riv2025-long-horizon-coding-agent-demo) specifies a JIRA-like app whose React frontend is deployed to S3 and CloudFront. Its build configuration lists these requirements:

- Vite, the build tool, configured for static build output
- Tailwind CSS v4 with the `@tailwindcss/vite` plugin
- React Router configured for client-side routing
- Build output optimized for CDN delivery through code splitting and minification
- Source maps for debugging, optional in production

Jonas can therefore leave source maps out of the production build and still meet the plan. Running `npm run build` in `frontend/` produces the `dist/` folder.